A brewery's developer is writing Python so that Claude can operate fermentation-logging software on a desktop. She tries to import every name from one module and cannot find the types that describe a click or a keypress.

For the computer toolset, in beta in the Claude Python SDK, the names are split across two modules. The base class, the call context and the result types come from `anthropic.tools.computer`. The input types come from `anthropic.types.beta`.

```python
from anthropic.tools.computer import (
    BetaAbstractComputerToolset20260801,
    BetaComputerCursorPositionResult,
    BetaScreenshotResult,
    BetaToolsetCallContext,
)
from anthropic.types.beta import (
    BetaComputerCursorPositionInput,
    BetaComputerKeyInput,
    BetaComputerLeftClickInput,
    BetaComputerScreenshotInput,
    BetaComputerTypeInput,
)
```

Each tool is a method on her subclass with the signature `(self, context: BetaToolsetCallContext, input)`, where `input` has the type matching that tool. The keypress method, for example, is `def key(self, context: BetaToolsetCallContext, input: BetaComputerKeyInput) -> None`.